**Q: What triggers `media_processing_failed` on the Claude Messages API, and can I trust `paths` to list every bad file?**

`POST /v1/messages` returns this code with HTTP status 400 when the content of one or more images or documents in the request is corrupt, is not the kind of file that its block takes, or cannot be rendered. Replace or remove each block listed in `paths`, then retry.

There is one exception to keep in mind about the list. Token counting stops at the first PDF that fails and then lists only that block. When you are counting tokens on a request with several PDFs, fixing the one reported may therefore reveal another failing PDF on the next attempt.